The Detailed Estimate Updates table in the earnings-analysis skill's report template (earnings-reviewer agent plugin, Anthropic's financial-services repository) covers at least the current year and the next year. For the current year it has Old, New and Change columns, and for the next year a New Estimate column. Its rows run through revenue with segment lines, gross profit and margin, EBITDA and margin, operating income and margin, net income, adjusted EPS, GAAP EPS, P/E and EV/EBITDA.